**Q: We maintain our own custom roles in Claude Enterprise and would rather not rely on the auto-generated one. Can our roles let team leads run smart reports?**

Yes. Go to **Organization settings > Roles** and look under **Product controls** for the **Smart Reports delegated admin** permission. It's the same permission carried by the automatic **Smart Reports delegates** role, and you can add it to one of your own roles instead. The permission isn't enough on its own, though. Each person still needs a scope, meaning the groups, departments, or cost centers they may report on, and you set that per person in **Manage access** on the smart reports page.